Code that names Claude models through SDK constants needs an SDK update before it can refer to Claude Opus 5.6 that way. Compare the installed version with the latest release. If moving to the latest release crosses into a new major version, plan a second migration alongside the model change, whose target is API version `2026-10-21`.